**Skipping form fields and reading tiny labels**

An insurance claims bot has to jump past several empty fields and then read a policy number printed in very small type. Its developer is building the handlers and wants to know how Claude expresses those two moves.

The computer use toolset (`computer_toolset_20260801`) on the Claude API has a member tool for each. Both arrive as `tool_use` blocks with `"toolset_name": "computer"`. For the jump, a block named `key` carries this input:

```json
{ "text": "Tab", "repeat": 4 }
```

The handler presses Tab four times from that single call. For the small print, a block named `zoom` carries a rectangle:

```json
{ "region": [100, 200, 400, 350] }
```

The numbers give the top-left corner `(100, 200)` and the bottom-right corner `(400, 350)` in screenshot pixels. The handler captures that region at full resolution and returns it as an image for Claude to inspect.